**`SearchFilters.attributes` and `Product.attributes`**

`SearchFilters.attributes` is where domain search dimensions go in a backend scaffolded by `/scaffold-commerce-agent`, a command of the commerce-builder plugin in anthropics/commerce-agents. Those dimensions are described in `domain_search_notes`. `Product.attributes` has a related job: a price that depends on the request, a date, or an account states its context there. The schema itself stays as it is. For an item offered by several sellers, the backend returns the offer it would sell.